**The click that erases migrated chats, sessions, and projects**

One action in Claude Desktop wipes out the projects, sessions, and chats that came over from a cloud provider to Claude Enterprise, along with work added to them since the move. It is offered in two places, the banner on the home page and **Settings > Privacy > Import**. Users should leave it alone in both: the control is labeled **Remove**.